**`ANTHROPIC_CONFIG_DIR` in Claude Code**

`ANTHROPIC_CONFIG_DIR` is a Claude Code environment variable that overrides the path of the Anthropic configuration directory, the directory that contains your Anthropic profiles. Export it in your shell before launching `claude`, since Claude Code reads shell environment variables at startup. The path in this example is a placeholder.

```bash
export ANTHROPIC_CONFIG_DIR="/home/you/my-anthropic-config"
claude
```